**Q: Reviewing a teammate's cleanup script for our beta MCP tunnel replacement. What mistake should I look for first?**

Search it for `mcp-tunnel-3`. During the replacement of a Claude Enterprise tunnel marked "This is a beta tunnel," that name belongs to the new install alone. A removal command that names `mcp-tunnel-3` acts on the new install, and so does one that runs in the new install's directory, so check any directory changes as well.

Each old install is stopped under its own name, which is `mcp-tunnel` by default. The commands that delete the old credentials must not mention `mcp-tunnel-3` either. If the old tunnel has several installs, the script needs to handle every one.